A fitness-equipment company uses a vendor's Claude-based coding assistant, and it also ships a workout-coach app that it built on Claude. Asked by the vendor to apply to Anthropic, the developer writes down a Google Cloud project ID and an outside contractor as the emergency contact.

Both entries need fixing for the Verification Portal application from a vendor's link, which covers zero data retention or Enterprise Frontier Safeguards (EFS, in beta). Cloud admins supply the IDs of the company's other Claude organizations, AWS accounts, Google Cloud projects and Azure subscriptions that use Claude, and Google Cloud projects go in as project numbers. The security contact must be reachable 24/7 and be on the company's email domain.

For the coach app, the application asks whether people outside the company use it and whether they can prompt the model. It also needs a link with a short description.